**Q: I edited my tracked `.env` without committing. Claude Code always strips secrets when `claude --cloud` uploads my local repo, right?**

That depends on your platform. On macOS, Linux, and WSL, the upload excludes uncommitted changes to some credential and key files, such as `.env`, `*.tfvars`, `id_rsa`, and `*.pem`. It also excludes uncommitted changes to files that a git filter such as Git LFS manages. A `Left on this machine:` notice names them, and the cloud session starts with each file's committed version, or without the file if none is committed.

On native Windows, uncommitted changes to tracked files upload as they are, including credential and key files. To keep an edit out of the upload, stash that file before starting the cloud session.